**Q: How do I let Claude Code write files in `docs/` without asking? `Write(docs/**)` has no effect.**

Write the rule as `Edit(docs/**)`. In Claude Code's permission rules, a path restriction meant for the `Write` tool, the `NotebookEdit` tool or the legacy `MultiEdit` tool belongs in an `Edit` rule, because `Edit` rules apply to all the built-in tools that edit files. Claude Code accepts `Write(docs/**)` in your settings, but it never matches an edit against it, which is why you saw no change.

```json
{
  "permissions": {
    "allow": ["Edit(docs/**)"]
  }
}
```

The same substitution holds for notebooks: where you were tempted to put `NotebookEdit(docs/**)` or `MultiEdit(docs/**)`, use `Edit(docs/**)`.